An auction house uses Claude to draft catalogue entries for antique clocks. Its Python test script writes a results row for each lot no matter what, leaving blanks where data did not arrive. Weeks later nobody can tell which blanks were real problems.

That script is the runner of an eval: it executes the Claude app on each input example and records what happened. When a case succeeds but a required field is missing, the runner should raise an exception and skip writing the row:

```python
for field in ("usage", "cost_usd", "latency_s"):
    if not row.get(field):
        raise ValueError(f"missing {field} on a successful case")
write_row(row)  # the script's own writer
```

A missing value on a successful case usually signals a field-name mismatch, a silent lookup failure or a default hiding an exception. Raising makes the fault loud, whereas a written row would pass as a result.